**Running a discovered tool on an MCP server**

After discovering a server's tools, a Model Context Protocol (MCP) client invokes one by sending three things in `params`: which tool to run (`name`), its inputs (`arguments`) and the per-request metadata (`_meta`). The message uses JSON-RPC 2.0 with a unique `id`, so the reply can be matched to it. In MCP version 2026-07-28 the method for this is `tools/call`. With the `_meta` contents abbreviated, asking for San Francisco's weather looks like this:

```
{"jsonrpc": "2.0", "id": 3, "method": "tools/call", "params": {"name": "weather_current", "arguments": {"location": "San Francisco", "units": "imperial"}, "_meta": {...}}}
```